Suppose a developer has written spreadsheet-analysis instructions for Claude and wants to know whether they are ready. Three checks apply: the text should be brief, its structure should be sound, and it should have been tried in actual use rather than only read over. These are the marks of a good Agent Skill. Anthropic's authoring guidance names conciseness, good structure and testing with real usage as the traits that let Claude discover a Skill and put it to effective use.